# Briefing for administrators: Claude Code 2.1.330

Claude Code is Anthropic's agentic coding tool for the terminal and IDE. Five changes in version 2.1.330 matter to people who manage it for an organization.

**Organization sign-in.** The release added sign-in to organizations that are managed in Anthropic's Enterprise Admin Console. Once a user has run `claude auth login`, Claude Code applies that organization's settings and uses the organization's cloud provider or gateway.

**Connector blocking.** An entry in `deniedMcpServers` that gives a name now hides only the claude.ai connector with that name. Other connectors at the same URL are not hidden by it. An administrator who wants all of them blocked has to deny the exact URL.

**Deletion commands.** More `rm` commands now ask for approval when they are aimed at the root, home, a top-level folder or the working folder. Where nobody can answer the question, the command is refused.

**Diffs in transcripts.** On the self-hosted runner, Bash commands skip the file diff when nothing needs it, which means that a transcript can lack the diff. Getting every diff requires setting `bashEditDiffEnabled` to true in managed settings.

**Charts.** Version 2.1.330 introduced easel, a built-in mod that draws charts when asked and also under MCP metrics results. It runs on macOS and Linux. Pro and Max plans have it, while Team and Enterprise plans have it where available. The automatic charts can be turned off in `/config`.